**What a restarted worker finds after a refresh was interrupted**

A worker that restarts after dying mid-refresh can't know whether `auth.claude.com` already used the customer's refresh token, and sending a used token again can end that customer's Linked billing connection (Claude Platform OAuth is in beta). Anthropic's Python sample therefore marks the stored record first and sends second. On restart, `refresh_connection()` sees the mark and raises `RefreshOnHoldError` without transmitting the token. The mark consists of `on_hold=True` and `hold_reason="lost"`, written through your `save_tokens()` function:

```python
# Hold first, so that the hold stays if the process stops mid-refresh.
held = replace(tokens, on_hold=True, hold_reason="lost")
save_tokens(connection_id, held)
```